**Briefing: the audit-xls skill**

Anthropic's GitHub repository anthropics/financial-services holds reference agents, skills and data connectors for financial-services work. Its earnings-reviewer agent plugin includes a skill named audit-xls, a set of instructions that directs Claude to audit a spreadsheet for formula accuracy, errors and common mistakes.

*What invokes it.* The skill's description lists these trigger phrases: "audit this sheet", "check my formulas", "find formula errors", "QA this spreadsheet", "sanity check this", "debug model", "model check", "model won't balance", "something's off in my model" and "model review".

*How far it reaches.* There are three scopes. Selection covers just the currently selected range. Sheet covers the current active sheet only. Model covers the whole workbook and adds financial-model integrity checks such as balance sheet balance, cash tie-out, roll-forwards and logic sanity. Claude is told to use the scope the user gave and otherwise to ask for one.

*When to go deepest.* Model scope is the deepest audit. It is meant for discounted cash flow (DCF), leveraged buyout (LBO), 3-statement, merger, comps (comparable companies) or any integrated financial model before it goes to a client or an investment committee (IC). Integrity checks run only at this scope, after the model type has been identified as DCF, LBO, 3-statement, merger, comps or custom.

*What always runs.* Formula-level checks apply at every scope. They include a search for the error values `#REF!`, `#VALUE!`, `#N/A`, `#DIV/0!` and `#NAME?`, and for hardcodes inside formulas: in `=A1*1.05`, the `1.05` should be a cell reference. They also look for a formula that breaks the pattern of its neighbors in a row or column, and for off-by-one ranges, where a `SUM` or `AVERAGE` misses the first or last row.